**Code review: what a MongoDB handler should return to a Claude Managed Agent**

A developer adapting the Claude Cookbook's Python fraud review agent (Claude Managed Agents with MongoDB Atlas) submitted this handler for the `get_transaction` custom tool:

```python
def tool_get_transaction(coll, transaction_id):
    doc = coll.find_one({"transaction_id": transaction_id})
    if not doc:
        raise KeyError(transaction_id)
    return doc
```

*Placement is right.* The function uses `pymongo` in the host application's process. The sandbox gets neither database access nor the connection string.

*Convert BSON values.* Custom tool results travel to the agent as JSON, and a raw document can hold `ObjectId` and `datetime` values. The cookbook's `_jsonable` helper descends through dicts, lists and tuples, writes each `datetime` with `isoformat()`, leaves str, int, float, bool and None alone, and applies `str()` to everything else.

*Trim the payload.* The cookbook's version removes `embedding` and `_id`. Its precedent search tool, `hybrid_search_similar_frauds`, is stricter and passes on seven fields per match: `transaction_id`, `text`, `amount`, `sender`, `recipient`, `decision` and `score`.

*Return the miss as data.* An unknown ID produces an error result, with no exception raised. The search handler does the same and adds `"similar": []`.

The revised code:

```python
def _jsonable(value):
    if isinstance(value, dict):
        return {k: _jsonable(v) for k, v in value.items()}
    if isinstance(value, (list, tuple)):
        return [_jsonable(v) for v in value]
    if isinstance(value, datetime):
        return value.isoformat()
    if isinstance(value, (str, int, float, bool)) or value is None:
        return value
    return str(value)

def tool_get_transaction(coll, transaction_id) -> dict:
    doc = coll.find_one({"transaction_id": transaction_id})
    if not doc:
        return {"error": "not_found", "transaction_id": transaction_id}
    return _jsonable({k: v for k, v in doc.items() if k not in ("embedding", "_id")})
```